The Merge queues permission and the `merge_group` event can be left out of the Claude Code GitHub App on GitHub Enterprise Server (GHES). If the GHES instance doesn't offer one or the other, create the app with the manual setup and omit both. Cloud sessions, Code Review, Claude Security, and plugin marketplaces work without them. GHES support is for Team and Enterprise plans, and Claude Security is in public beta for Enterprise plans.